Turning on progress updates means setting `display` to `"updates"` inside a request's `thinking` field, a beta option on the Messages API that reveals Claude's notes between tool calls. Where no `thinking` field exists, there's nowhere to put that value. This is the case for an agent in Managed Agents, so the setting is unavailable there and session events are the way to track progress.